# How to Set Up an Evaluator Before Improving a Prompt

The prompt engineering cycle in Claude Academy's course Claude with Google Cloud's Vertex AI has five steps: set a goal, write a basic initial prompt, evaluate it against your criteria, apply prompt engineering techniques, and re-evaluate to verify that results improved. Two of those steps involve evaluation, so you need a robust setup to measure improvement systematically.

**Generate a dataset.** Create test cases that represent real-world scenarios. For a prompt that writes a one-day meal plan for an athlete, the inputs are height, weight, goal and dietary restrictions.

**Write specific criteria.** State what a good output must include. The meal-plan prompt has three criteria:

- a daily caloric total
- a macronutrient breakdown
- meals with exact foods, portions and timing

Criteria serve two readers. The evaluation model, which grades the outputs, uses them to score consistently, and you use them as clear targets for improvement.

**Automate the scoring.** Evaluate every output by consistent criteria.

**Track performance.** Monitor improvements across iterations of the prompt. Dataset generation, automated scoring and performance tracking are the three parts of the evaluation framework.

**Choose a cautious concurrency.** Concurrency is the number of requests running at the same time, and it needs care because of API rate limits. Begin with 1 to 3 concurrent requests. Raise the number only if you do not encounter rate limiting errors.

With the evaluator ready, run the initial prompt through it to complete the third step of the cycle.